**Briefing: the OracleDB plugin**

OracleDB is a plugin in the Claude marketplace, the part of claude.com where plugins are listed. Its subject is Oracle Databases, and its listing describes it in one sentence: "Connect, query, and interact with Oracle Databases and their data."

That description names three activities. The first is connecting, which means establishing a link to an Oracle Database. The second is querying, which means asking the database for the data it holds. The third is interacting, a broader word that the description applies both to the databases and to the data inside them.

The plugin carries the label "Anthropic verified," which is displayed together with its name and description. The listing also includes an install count, which stood at 460 when this briefing was prepared.

The plugin's name is written as one word, OracleDB, and its marketplace address uses the lowercase form: https://claude.com/marketplace/plugins/oracledb.